Choosing a starting point among Anthropic's legal tools comes down to picking the agents that fit the work at hand, and an agent's name indicates the workflow it handles. The recommended next step is adjustment: the connectors, the `CLAUDE.md` practice profile and the skill beneath the agent get tuned to the team's way of working. That order of steps comes from the Claude for Legal README, which calls agents "the most common surface."